**Would a larger budget get Claude to reflect on each tool result?**

*With extended thinking on the Claude API, my agent plans up front, calls a weather tool, then answers with no further thinking. Maybe `budget_tokens` is too low?*

The budget sets how deep the thinking goes, but the timing you describe comes from a missing beta. Without it, Claude under extended thinking thinks once, at the start of the turn. To get thinking after tool results, known as interleaved thinking, send this beta with the request:

```text
interleaved-thinking-2025-05-14
```

It works only on certain models, so confirm that yours is one of them. Claude Opus 4.6 is a known exception: it ignores the beta, and adaptive thinking is what to use there.